**The agent seems finished, yet nothing has been evaluated**

An agent posts what reads like a final answer, but one script it started earlier, such as a slow test run, is still open. In a Claude Managed Agents session created with `async_tools={"type": "enabled"}`, that one script is enough to hold things up. The delay lasts until the last script is no longer open or until a stop ends the turn, and only then can the outcome's evaluation go ahead.